Menu labels and item names for an indie video game are translated by a small script that calls Claude Opus 4.8 with a tight `max_tokens` and no `thinking` field. After the studio switched the model to `claude-fable-5-2`, output token charges rose and the limit began to feel too small.

The two models treat a missing `thinking` field differently. Claude Opus 4.8 leaves thinking off unless asked. Claude Fable 5.2 runs the same Messages API request with adaptive thinking, in which the model decides when and how much to think. Those thinking tokens are billed as output tokens, and `max_tokens` must hold the thinking as well as the translation.

The studio should revisit `max_tokens` and lower `effort`, the parameter that controls how deeply the model thinks, from its default of `high`. Switching thinking off isn't possible: `thinking: {type: "disabled"}` returns a 400 error on Claude Fable 5.2.